Starting a warehouse stock-lookup assistant, an engineer opens a blank `types.ts` and begins sketching shapes for an outgoing turn, an incoming reply and a tool definition by copying fields out of logged JSON.

None of that needs writing. The Claude API TypeScript SDK (`@anthropic-ai/sdk`) already provides types for its data structures, and code should use them throughout instead of redefining equivalent interfaces. Among them are `Anthropic.MessageParam` for an entry in the `messages` array, `Anthropic.Message` for a message returned by the API, and `Anthropic.Tool` for a tool definition.

```typescript
import Anthropic from "@anthropic-ai/sdk";

const client = new Anthropic();

async function ask(messages: Anthropic.MessageParam[]): Promise<Anthropic.Message> {
  return client.messages.create({
    model: "claude-opus-5-6",
    max_tokens: 16000,
    messages,
  });
}
```

The SDK's types also describe `response.content` as a discriminated union of blocks, so TypeScript requires narrowing by `.type` before `.text` can be read.